Enterprise Frontier Safeguards (EFS) turns on in an existing Claude Platform workspace through three steps. They don't apply to the Default Workspace, Legacy zero data retention workspaces, or workspaces linked to one customer.

1. Check what turning on EFS changes. With live traffic, also check when Access Transparency, the record of Anthropic personnel's access to your data, turns on.
2. If there's traffic, get the customers' user profiles approved, send their IDs, and move other traffic out.
3. Turn on EFS.

After step 3, Anthropic can refuse requests that have no approved ID.